Creating the workspace comes first for organizations on Claude Platform on AWS that have no Legacy Zero Data Retention (ZDR) arrangement. At that moment on the Workspaces page the storage bucket hasn't been added yet, which is why the **Enterprise Frontier Safeguards** card must not be selected. The new workspace should receive no traffic until this beta feature is switched on there.